**Reading a mod's pane that is too long to fit**

When a pane drawn by a Claude Code mod holds more rows than fit on screen, the Up and Down arrows scroll it, provided the pane has keyboard focus. For bigger moves, PageUp and PageDown go one page in either direction, Home goes to the pane's top and End goes to its bottom. In the keybindings file these default keys map to `pane:scrollUp`, `pane:scrollDown`, `pane:pageUp`, `pane:pageDown`, `pane:top` and `pane:bottom`, in that order, and all six live in the context named `Pane`.